**Telling agents apart in the UI**

Each agent in a Claude Code plugin is marked visually in the UI by one of six values: `red`, `magenta`, `yellow`, `green`, `cyan` or `blue`. Anthropic's plugin-dev agent-development skill gives two pieces of advice on assigning them. Different agents within one plugin should have distinct values, and agents of a similar type should be given consistent ones. The value is set in the agent's YAML frontmatter through the required field `color`:

```yaml
color: green
```